**Changing the spreadsheet analyst's model, tools or prompt**

Changing the agent in the assistant-ui Claude Managed Agents quickstart starts with an edit to `agents/spreadsheet-analyst.md`, which holds the model, the tools and the system prompt. The result is a new version of the existing agent rather than a second agent, and it is picked up by the next session. Publishing takes one `ant` CLI command without arguments:

```bash
ant apply
```